`zoom-mcp` is the Zoom plugin skill for work done through MCP (Model Context Protocol), where the agent chooses tools contextually. The decision matrix in the plugin's "APIs vs MCP Routing" guide, part of Anthropic's knowledge-work-plugins repository, routes a request to it when the primary requirement is AI interaction, dynamic tool discovery, AI Companion workflows or external AI interoperability.